**Enabling tools, gating calls, and adding `cache_control` on an SDK toolset**

Three common needs map to three constructor options on Anthropic's beta browser and computer toolsets for Python and TypeScript. To choose which of the toolset's member tools are turned on, pass `configs`. To let your code accept or reject every call Claude makes, supply a callable as `confirm`. To put a field like `cache_control` on the toolset's `tools` entry, use the similarly named but separate option `tool_configs` in Python or `toolConfigs` in TypeScript.